Marguerite, a choir director, is about to add a merch design tool to Claude so she can make shirts for a concert tour. Before clicking, she wants to know what the login step will ask of her, because she is setting it up between rehearsals and doesn't want surprises.

For the Merch Maker plugin, the Claude marketplace listing puts this under what to know: the user signs in to Merch Maker with an email code when connecting. The sign-in happens at connection time, so Marguerite should have her email inbox open when she adds the plugin. She uses the code to sign in, and can then start describing the shirts she wants for the choir.